**An `errored` scan with a `null` `reason`**

A `content_scan` with `status` of `errored` and a `null` `reason` is a persistent result in the Claude Enterprise Plugins API. It stays for as long as the compliance configuration that prevented the scan is in place. An `errored` scan has no `assessment`. A security inventory job that flags `errored` scans will therefore flag the same plugin on every run while that configuration remains.